Whether a Claude apps gateway's raised sign-in limits can come back down after a rollout depends on refresh tokens. If the identity provider issues them, Claude Code renews each session silently, and lowering `rate_limits.device_authorization` and `rate_limits.device_verify` is fine. If it doesn't, sign-ins recur, so the two limits remain raised and need room for that recurring load too. The interval at which developers have to sign in again is the gateway's `session.ttl_hours`.